A logistics company keeps its shipment-tracking tools on servers that live only inside the corporate network. The team has wrapped those tools as Model Context Protocol (MCP) servers, and it now wants a Claude-powered dispatcher assistant to call them. So far, an engineer has been copying query results into prompts by hand, because the servers have no public address.

MCP tunnels on Claude Platform fit this case. A tunnel connects a Claude Platform workspace to private MCP servers that run in the company's own network. Once the tunnel is deployed, the dispatcher assistant can reach the tracking tools in either of two ways: as an agent in Claude Managed Agents, or through requests to the Messages API. The feature is a research preview on the Claude API, so the team has to request access before building on it.